**Can different teams in our company get different Claude Code settings, or is it one config for everybody?**

On a Claude Enterprise plan, different teams can get different settings. Owners can now give each group of members its own Claude Code server-managed settings, which are the settings an organization manages centrally for its members, instead of applying one organization-wide configuration to everyone. The feature is called group-based Claude Code settings, and Anthropic lists it for IT staff and admins on Enterprise accounts. An engineering group and a support group, for example, could each receive their own configuration rather than sharing a single one.